The founder of a small device company asks her protocol team under what conditions the trial could be stopped before its planned end. Anthropic's clinical-trial-protocol skill, in the anthropics/healthcare repository, names six circumstances for early study termination in protocol Section 10.2:

1. The safety profile is unacceptable, meaning the rate or severity of serious adverse events (SAEs) exceeds acceptable risk.
2. An interim analysis shows futility, a low probability of achieving the study objectives.
3. New data from other studies render the study obsolete or unethical.
4. FDA or another regulatory body requests termination.
5. The sponsor decides to stop for business, financial or strategic reasons.
6. Enrollment is inadequate, because sufficient participants cannot be enrolled within a reasonable timeframe.

A funding decision by her own company as sponsor would fall under the fifth item.